**Q: I'm new to AI reviewers. How would Greptile know my team's conventions and the quirks of our codebase?**

Greptile gives that job to a sub-agent, a helper agent that handles one part of the work. According to Anthropic's case study, Greptile makes heavy use of the Claude Agent SDK's sub-agent capabilities, and one of its sub-agents is responsible for memory retrieval. That sub-agent draws on a bank of information holding the coding standards your team has expressed, idiosyncrasies Greptile has learned about the codebase, and context taken from documentation, claude.md files and cursor rules. The accumulated knowledge feeds into every review.